Respond to Review Case is the POST endpoint among the Review routes of the Claude platform's beta Compliance API. Through it, a caller sends their conclusion on the review case named by `case_id`. Sending a response closes that case, and once a case is closed it can't be reopened.

```
POST /v1/compliance/review/cases/{case_id}/respond
```